Shared tool errors in the Anthropic SDK for Python are exported from `src/anthropic/tools/__init__.py`, so `src/anthropic/tools/browser.py` and `src/anthropic/tools/computer.py` should export only errors specific to their own toolset. Renaming an existing type through a `TypeAlias`, a plain assignment or an empty `BaseModel` subclass is accepted only when it keeps an old public name importable. Reviewers mark breaches of either point as Important, following the repository's own rules in REVIEW.md of anthropics/anthropic-sdk-python.